**Clearing saved OAuth state for an MCP server in the Inspector CLI**

To start over with an MCP server's authorization, its saved OAuth state has to be gone before the connection is made. In the MCP Inspector CLI (`mcp-inspector --cli`) that is the job of `--relogin`. Be aware that it reaches the authorization server too: where that server advertises a revocation endpoint, the existing grant gets revoked as part of the run. To delete the stored state while leaving the grant unrevoked, pass `--relogin` together with `--no-revoke`.